# Interview question with a model answer: configuring the Anthropic Go SDK client

**Question.** "A batch tool calls the Claude API from Go. Most calls carry a team header, one call needs a different header value plus a body field the library does not type, and another call targets an endpoint with no typed method. How would you set this up?"

**Model answer.** Start from the SDK's configuration style, the functional options pattern. Every function in `github.com/anthropics/anthropic-sdk-go/v2/option` hands back a `RequestOption`, a closure that changes a `RequestConfig`. Such an option has two homes: the `anthropic.NewClient(...)` call, or the trailing arguments of one request.

```go
client := anthropic.NewClient(
	option.WithHeader("X-Some-Header", "custom_header_info"),
)

message, err := client.Messages.New(ctx, params,
	option.WithHeader("X-Some-Header", "some_other_custom_header_info"),
	option.WithJSONSet("some.json.path", map[string]string{"my": "object"}),
)
```

The client option puts the header on every request. The special call stacks two options: the first replaces the header value, and the second inserts the undocumented field into the body at a path written in sjson syntax.

The untyped endpoint needs no second library. `client.Get`, `client.Post` and the other HTTP verb methods reach undocumented endpoints, and they respect the `RequestOptions` configured on the client, retries included.

**Follow-up.** "What if you need to hook into requests or swap the transport?"

A strong candidate names the option for each job: `option.WithMiddleware` adds request middleware, and `option.WithHTTPClient` replaces the default `http.Client`. Mentioning `option.WithDebugLog(nil)` as a possible aid during debugging completes the answer.

**Weak signals.** Building a second client only to change one header, or assuming that a request accepts only a single option.